A new integrations engineer, Tomás, needs to know every kind of notification that his team's MCP (Model Context Protocol) server offers. He has been reading the server's code and copying names into a spreadsheet by hand.

One call to the MCP Inspector CLI replaces the spreadsheet. The `events/list` method belongs to the Events extension, which exists only on the 2026-07-28 protocol and later, so the command includes `--protocol-era modern`:

```bash
mcp-inspector --cli https://example.com/mcp --protocol-era modern --method events/list
```

The CLI lists every event type across all pages, so Tomás doesn't have to page through results himself. If a type that he expects is missing from the list, he should look under `excluded`. There the CLI reports any type that it left out because the type's `x-mcp-header` annotations are invalid. Without a global install, he replaces `mcp-inspector` with `npx @modelcontextprotocol/inspector`.